Scheduled tasks are the Claude Cowork feature for running recurring work. Cowork is Claude working directly with a person's files, folders, and apps on multi-step jobs, and a scheduled task applies that to work that repeats. The Claude Academy course "Introduction to Claude Cowork" lists running recurring work this way among the skills it teaches.